Before adding feature-specific fields to a Claude API integration, a C# developer can start from code that already builds. Three imports, one client, one awaited request and one print statement are enough. The request names `claude-opus-5-6`, caps output at 1024 tokens and carries the user text "Hello, Claude". In the Anthropic C# SDK those values go into a `MessageCreateParams` handed to `client.Messages.Create`.

```csharp
using System;
using Anthropic;
using Anthropic.Models.Messages;

AnthropicClient client = new();
var message = await client.Messages.Create(new MessageCreateParams { Model = "claude-opus-5-6", MaxTokens = 1024, Messages = [ new UserMessageParam { Content = "Hello, Claude" } ] });
Console.WriteLine(message);
```